**Every time I start working with Claude I paste in the same background about my team and how we do things. Is there a feature so I can set that up once and reuse it?**

Look at Projects and Skills. Those are the two Claude features used to give Claude reusable context, meaning background that can serve more than one piece of work. Artifacts, which are often mentioned next to them, do a different job: they are for creating and sharing work such as designs, decks, and documents. For a guided introduction, the Claude 101 course on Claude Academy teaches how to use Projects and Skills for reusable context, and it is open to a Claude account on any plan.